Ten minutes before the morning meeting, a plant manager learns that something is off in the overnight data. She has no time for an explanation of failed joins or time zones.

The "Saying it well" guidance in `absent-is-not-zero.md`, a shared file of Anthropic's Claude for Manufacturing plugin, is written for a reader like her. It says that the plant person does not need the mechanism behind a data problem. In the file's words, "They need to know which numbers to trust and what to go fix." A report that follows this guidance gives the manager those two things: which figures are reliable, and which action to take, such as re-running after the next export or checking a scheduled job.